**In Anthropic's example research agent, what steps does the Google Drive Skill tell Claude to follow when it looks for documents?**

Anthropic's March 5, 2026 guide "Skills explained" includes a sample Google Drive navigation Skill, written for an example company called Meridian Tech, as part of a competitive-analysis research agent. A Skill is a folder of instructions, scripts and resources that Claude loads when it is relevant to a task. This one gives Claude five steps:

```
1. Identify topic category (product, market, customer)
2. Search relevant folder with targeted keywords
3. Retrieve 3-5 most recent/relevant documents
4. Cross-reference with `/Strategy & Planning/` for context
5. Cite sources with file names and dates
```

In the example company's Drive, `/Strategy & Planning/` holds OKRs, quarterly plans and board decks.